A help desk ticket reaches an agency's Claude for Government administrator: an inspector wants to bring her old web chats into Claude Desktop, but the page she was told to look for in **Settings** does not exist on her machine. A second ticket says the page is there but reports that import is off.

The page in question is **Import & export**, where the import from Claude for Government Web (the web app) starts. The administrator first confirms that the member's app is up to date, since the import needs Claude Desktop 4.29.0 or later and a restart after updating. If the app is current and the **Import & export** page is still missing, or says import is off, the administrator should contact their Anthropic representative.